Keeping tenants separate in a Claude Agent SDK deployment takes three measures together: a separate filesystem for each tenant, `CLAUDE_CODE_DISABLE_AUTO_MEMORY=1` in `env`, and an empty setting sources list (`settingSources: []` in TypeScript, `setting_sources=[]` in Python). These steps are needed because host-level configuration and per-directory memory can reach the process whatever the list contains, which makes default `query()` options unsuitable for isolation. One input survives separate filesystems: a process authenticating with an organization credential still fetches server-managed settings.